**Q: I installed Claude Code on Windows with npm, and now my Python agent won't connect. It says something about refusing a batch script. I never wrote a batch script!**

npm wrote it for you. An npm install creates a small launcher, or shim, called `claude.cmd`, and that file is a batch script. On Windows, the Python Claude Agent SDK won't connect when the CLI path it uses is a `.bat` or `.cmd` file, and the npm shim counts. You get a `CLIConnectionError` that begins like this:

```
Refusing to execute batch script 'C:\\Users\\you\\AppData\\Roaming\\npm\\claude.cmd'
```

The SDK needs a native `claude.exe` in its place. This check has been in `claude-agent-sdk` since version 0.2.124.